The head of research operations at an investment fund is asked by a colleague how expert material from an outside provider would actually reach the AI model that the team uses. For the Third Bridge plugin in the Claude marketplace, the company gives its own account. Third Bridge says that its MCP, the component that directs the model to the company's data, "systematically and securely instructs Large Language Models (LLMs) to query insights from our database into their systems". In that description, the model is instructed to query the Third Bridge database, and the insights come into the model's systems. Third Bridge also claims two benefits from this arrangement, namely streamlined workflows and improved output. She can pass this on as the vendor's claim about how the plugin works.